Three named edge cases describe where a Claude ticket classifier, for example one running on `claude-haiku-5-5`, might assign the wrong intent:

- **Implicit requests:** the customer states a need indirectly.
- **Emotion over intent:** the customer's dissatisfaction gets priority over the underlying problem.
- **Multiple issues:** one interaction raises several matters, which obscures the primary concern.

These three are not a complete inventory, and a particular support operation might have edge cases unique to it.